`password` is a field of the object passed to `joinMeeting` in `@zoom/meetingsdk-react-native`. The Zoom plugin, a partner-built Claude plugin in anthropics/knowledge-work-plugins, notes in its React Native join-meeting example that this field is optional in the API shape. The same note warns that the meeting's settings may make it mandatory. The example includes the field with a placeholder value:

```tsx
const zoom = useZoom();

await zoom.joinMeeting({
  userName: 'participant-name',
  meetingNumber: '123456789',
  password: 'meeting-password',
  userType: 1,
});
```